A `400` response from the organization webhooks endpoints of the Admin API (`/v1/organizations/webhooks`, beta on the Claude API) has these among its causes: the `url` breaks the rules for endpoint fields, a create request names no event types, or the organization lacks a default workspace. In the first two cases, the bad `url` and the missing event types, the error message explains the problem.